The Fibery plugin for Claude is made up of two components, shown under "What's included" on its claude.com marketplace page. One is `fibery-architect`, which designs and builds a Fibery Space in the connected workspace or changes one the team already runs. The other is `fibery-health`, which checks the health of a Fibery workspace or Space. Together they match the plugin's two stated jobs of setting up processes and auditing.